A developer of a property-listing writer on the Claude API keeps a backlog of Claude Platform features, models and settings that she might adopt. Her manager asks which of them could make listings arrive faster, and she needs a quick filter.

There are five ways for an item to reduce latency:

1. Fewer calls.
2. A shorter time to first token (TTFT), the wait before output begins.
3. Fewer output tokens.
4. Faster output.
5. Less time spent outside the model.

For each backlog item she asks which of the five it could affect. One that could affect any of them becomes a candidate: she reads its documentation page, then times it and runs the quality eval. The filter says nothing about size, because seconds depend on the model, the workload, traffic load, time of day and the network.